Custom instructions in Claude are preferences about how Claude works with a user in general. Examples are "ask clarifying questions before starting" and "keep explanations concise". Their scope is universal: they apply to everything Claude does for that user, whatever the task. This sets them apart from Skills, which are packaged approaches for particular types of work that activate only when they are relevant.